events-and-field-services-proposals is a proposal-writing component of the Proposal & eSign Proposals plugin, which Automations.app makes for the Claude marketplace. The plugin's listing names seven kinds of proposal that this component writes: event, photography, catering, construction, field services, facilities and logistics. It sits alongside five other components in the same plugin.